**Who turned off this federation rule, and will Terraform undo it?**

The person's identity is in the Compliance API, which records the change along with who made it. As for undoing it, the Anthropic Terraform provider surfaces the difference in the next plan and enables the rule in that workspace again on the next apply. If the rule has `applies_to_all_workspaces` set to `true`, the disable affected only the `workspace_ids` list. All of this concerns a workspace named by an `anthropic_federation_rule_workspace`, the resource that enables a rule in one additional workspace.